**Arguments to `#compact_before_next_turn` (Anthropic Ruby SDK)**

`#compact_before_next_turn`, which schedules a summary of the conversation in the Ruby SDK's beta tool runner under the `compact-2026-09-04` beta, takes the same config as the `compaction:` param of `messages.create`. One use of that config is giving your own summarization instructions. If you call the method again before the compaction runs, the new call replaces the pending one.

```ruby
runner.compact_before_next_turn({type: :summarize, instructions: "Keep the page URLs found so far."})
```